**Q: I've spent two days trimming words from my prompt to get faster, cheaper responses from the Claude API. Is there an easier route that I'm missing?**

Possibly: try a different model. Anthropic notes that latency and cost can sometimes be improved more easily by choosing another model than by prompt engineering. This holds only some of the time, so treat a model change as an option to test. Run the candidate model through the empirical tests that you built for your success criteria and compare the results. The broader point is that prompt engineering suits the criteria that a prompt can control, and it is not the best fix for every goal or failing eval.